Ingrid's team at an energy consultancy has moved a reporting service from a trial workspace into its permanent one. The service's Anthropic tokens need to follow it, and the trial workspace should drop out.

The service gets its tokens from a federation rule, which binds an external OIDC identity to Anthropic. In the Claude API's Update Federation Rule endpoint, `POST /v1/organizations/federation_rules/{federation_rule_id}`, the `workspace_id` body parameter replaces the rule's existing single workspace enablement and removes the previous one. Ingrid sends the permanent workspace's ID in `workspace_id`, authenticating with an `org:admin` OAuth token. The workspace must exist in her organization, or the request gets a 400 error.

This works because her rule is enabled for one workspace. When a rule is enabled for more than one, `workspace_id` is rejected with 400, and the `/federation_rules/{federation_rule_id}/workspaces` sub-resource is the one to use instead.